**Where `remoteFileDownloads` is set in Claude Desktop**

Claude Desktop lets users copy files from a remote session's folders to their own device. The `remoteFileDownloads` key, which needs Claude Desktop 5.1231.0 or later, decides which files they can copy from an SSH host or from a Code session in WSL. It takes `limited` (certain document, image and text files, each with a size cap), `all` (any size, any type that the app doesn't refuse), or `none`.

Four places can carry the key, and they differ in who controls the value.

Device management is the first. An administrator puts the key in a profile or policy, and when that profile or policy is machine-scoped, users have no way to edit it.

The Enterprise Admin Console is the second. Its value reaches devices that use the console's configuration, although some device profiles and policies can override it.

A bootstrap response is the third. The key belongs inside the `codeSurface` object rather than at the top level:

```json
{
  "codeSurface": {
    "remoteFileDownloads": "limited"
  }
}
```

The in-app configuration window is the fourth. From Claude Desktop 5.11492.0 onward, the key is listed under **Code surface** as long as Code is enabled. The user can change whatever is set there, so this location suits a personal preference and does not suit a limit that must hold.

Changes delivered by an administrator arrive in a running app. When device management, the console, or a bootstrap server supplies a new value, Claude Desktop applies it with no relaunch.